Marta is a solo lawyer who advises three companies on their use of AI. On Monday she reviews a vendor agreement for one of them, and on Tuesday she drafts a policy for another. She wants the facts and negotiating positions of each job kept with that job alone.

The matter-workspace skill in the ai-governance-legal plugin, part of Anthropic's claude-for-legal repository on GitHub, exists for this. A matter workspace keeps one client's or engagement's context separate from every other, and the skill manages those workspaces. It describes itself as a thin file-management layer for multi-client practitioners in private practice, whether solo, small firm or large firm, so that context from one matter does not leak into another. Marta starts by creating one workspace per engagement:

```
/ai-governance-legal:matter-workspace new acme-msa-2026
```